Among the tips in the `/architecture` skill of Anthropic's Engineering plugin is "Name your options". Users are advised to list their alternatives even when they already lean one way, because, by the skill's account, explicit alternatives lead to a more balanced analysis. The skill creates Architecture Decision Records (ADRs) or evaluates system designs and is stored in the anthropics/knowledge-work-plugins repository on GitHub.